**Worked example: sorting a team's Claude Code instructions**

A team collects four instructions that its developers keep giving Claude in Claude Code and decides where each should live. The options are CLAUDE.md (the file for conventions), a skill (a procedure triggered by its description) and a hook (code that runs).

**Item 1: a naming rule and a note on which directory new files go in.** These hold for every task, so they are written into CLAUDE.md, the home for conventions that apply all the time.

**Item 2: the release checklist.** One developer typed the same multi-step instruction before each of the last two releases. Twice is the threshold in the rule of thumb, so it becomes a skill. It also concerns one particular kind of task, which is what separates skill material from CLAUDE.md material.

**Item 3: the migration recipe and the pre-PR check.** Both are procedures that the team repeats, and each is packaged as a skill for the same reasons as the checklist.

**Item 4: one rule that must never be skipped.** A developer proposes adding it to CLAUDE.md in bold. The team chooses a hook instead. CLAUDE.md and skills are instructions that Claude follows, while a hook is code that actually runs, and an unskippable rule needs the second kind.

The team also builds a verification skill and checks it into the project's `.claude/skills` directory. From then on all members share it, and their work gets the same automatic check without a reminder from anyone.